A procurement manager drafting criteria for an AI supplier assumes test scores should settle the choice, and she looks for a large company that decided on other grounds. Thomson Reuters did. It was one of Anthropic's earliest enterprise customers, and according to Anthropic's July 8, 2026 article the deciding factor was not a benchmark. "The number one thing that spoke to us was Anthropic's approach to building enterprise AI," said CTO Joel Hron, who cited transparency, safety and responsible AI development. The first proof point of the partnership was deep research in legal, which the two companies built together. It came about as both teams noticed that Anthropic's engineers used the tools the way Thomson Reuters was already shipping them.